A controller closing the quarter has to trace what moved through one of the firm's legal entities between two dates, but he has just taken over the role and isn't sure which Clear Street accounts and entities he can even see.

The Clear Street Studio connector for Claude handles both steps. As reference data, it can list the accounts and entities the user has access to, so he can ask Claude for that list first. It can then search activity for an account or for a legal entity over a date range, so he names the entity and the start and end dates. Clear Street's marketplace listing says Claude only sees what his Studio permissions allow, and the connector requires a Clear Street Studio login with AI connector access enabled.